**A shared request builder that always adds `tools`**

Code that builds every Claude Messages API request from one template tends to attach `system` and `tools` each time. On a continue request of a message thread (beta header `message-threads-2026-08-12`) either field is a 400, even when set to `null`, so both must be left out. Forgetting `previous_message_id` is likewise a 400. A developer searching these responses for something like `thread_fingerprint_mismatch` will find no such label, because these are among the thread 400s that carry no `error_code`.